Greenhouse growers want to ask a monitoring app questions such as "how warm was bay three last night?", and the answer has to come from the app's own sensor lookups. The whole stack is Java, and the team would rather not add a second language just to bring Claude in.

The Java SDK covers this plan. It supports the Claude API, so the app can send the grower's question to Claude from existing Java code. It also supports tool use with annotated classes, which lets the team describe a sensor lookup as a Java class for Claude to use. That annotated-class support is in beta, and the team should treat it as a beta feature in its schedule.

One product is missing from the Java lineup: the Agent SDK is not yet available for Java. A design for this app should rest on the Claude API and tool use.